**Q: I'm new to this. I'd like to ship a PDF guide and a little `.ico` icon with my plugin. Does the Claude plugin directory care about file types?**

It does, and both of those files would get the plugin held for a reviewer. The plugin folder (the one containing `.claude-plugin/plugin.json`) should hold only these kinds of files:

- Text files, a group that includes SVG
- Complete PNG, JPEG, GIF, and WebP images
- Font files

Every other binary file triggers the hold under the finding **Files or downloads the validator couldn’t inspect**. That covers `.ico`, `.pdf`, and `.zip` files as well as compiled executables. To avoid it, rewrite the guide as a text file and save the icon as a PNG or an SVG before you run **Validate** in the developer portal.